Claude in Chrome sometimes can't see the webpage that is open. The checks for this problem are to refresh the page, confirm that the extension is enabled, and verify that permission has been granted for the current site. Timing can also be the cause, because sites that rely on heavy JavaScript may take a moment to finish loading.